**Q: The memory mount is one big notes file that the agent keeps appending to, right?**

No. The mount path of a Claude Managed Agents memory store (public beta) is a directory that holds files. When a store is attached to a session it appears at `/mnt/memory/{store-name}`, and Claude reads and writes files inside that directory with its standard file tools.

The Claude Cookbook shopping-assistant example of April 24, 2026, whose Python code defaults to the model `claude-sonnet-4-6`, shows this. The store was mounted at `/mnt/memory/shopper-preferences`, and the agent saved its notes to a file within it, `/mnt/memory/shopper-preferences/preferences.md`. In a later session it listed the directory before reading that file:

```bash
ls /mnt/memory/shopper-preferences/
```